Priyanka maintains a Windows app for remote fitness classes. Her screen needs a "Join" button, a "Leave" button, and logic that greys out "Join" while a class is already running.

Four session methods on `IZoomVideoSDK`, the main interface of the Zoom Video SDK for Windows, cover these needs. The Zoom plugin's Windows API reference declares them as:

```cpp
virtual IZoomVideoSDKSession* joinSession(ZoomVideoSDKSessionContext& params) = 0;
virtual ZoomVideoSDKErrors leaveSession(bool end) = 0;
virtual IZoomVideoSDKSession* getSessionInfo() = 0;
virtual bool isInSession() = 0;
```

`joinSession` takes a `ZoomVideoSDKSessionContext`, in which the session name, user name and JWT token are required, and returns the session object. `getSessionInfo()` gives back the current session later, with the same `IZoomVideoSDKSession*` type. `leaveSession(bool end)` leaves or ends the session and reports a `ZoomVideoSDKErrors` value. The `bool` from `isInSession()` drives Priyanka's button state.